A property management firm is switching its tenant-facing agent to a newer model. The maintenance coordinator is the named person for two pieces of guidance on repair requests, and she asks whether the switch requires anything from her.

It does under the `CONTRIBUTING-skills.md` template in Anthropic's single-agent-loop-kit. Her guidance consists of skills, which the agent loads on demand. The template's retirement rule says that at every model upgrade, each owner reruns the with and without test for their skills and deletes the ones that no longer help.

That test is the one a skill passes before shipping: the agent is tested with the skill and without it, and the score has to be better with it. She reruns it for both skills on the upgraded model, keeps any skill that still improves the score, and deletes any that does not.